**The WeTransfer Plugin for Claude: An Overview**

WeTransfer is listed as a plugin in the Claude marketplace. Its purpose is to let a person send files out of a chat through WeTransfer, using that person's own WeTransfer account. Delivery takes one of two forms: the user can receive a shareable link, or the files can be emailed to recipients.

The listing also refers to the plugin as a connector, because it links a WeTransfer account to the conversation. Once the account is connected, the user asks for a file from the chat to be shared. Documents, images, exports and generated assets are all named as examples of what can be sent. The connector uploads the requested file to WeTransfer and hands back a download link that can be passed along. All of this happens inside the conversation, so the user does not have to leave the chat to create the transfer.

File size is one of the points the listing raises. It says that the plugin lets users send large files without bloating the conversation.

The plugin's tool list has exactly one entry:

```
send_files
```

That single tool, `send_files`, is everything the WeTransfer plugin provides in the way of tools. It matches the plugin's narrow job, which is getting files from a Claude conversation into a WeTransfer transfer, whether the result is a link or an email.